Debugging parity between the Python and TypeScript versions of toml 0.10.2 was ranked above TypeScript style, so the port keeps every function, class, method and parameter name exactly as Python had it, even in snake_case. File names carry over as well: `toml/<name>.py` becomes `src/<name>.ts`, and the package file `toml/__init__.py` becomes `src/index.ts`. The ban on renames and this path scheme appear in `examples/run1-toml/RULEBOOK.md` in the repository anthropics/code-migration-kit-with-claude-code.